**What the Zoom plugin's Android versioning notes are based on**

The Zoom plugin for Claude is a partner-built plugin in the GitHub repository anthropics/knowledge-work-plugins. It helps plan, build and debug Zoom integrations. Among its files is a short reference titled "Android Versioning and Compatibility", stored at `partner-built/zoom-plugin/skills/video-sdk/android/references/versioning-and-compatibility.md`, which covers the Zoom Video SDK (software development kit) for Android.

The reference opens by recording the package it drew on. That package is `zoom-video-sdk-android-2.5.0.zip`, and its internal version string is `v2.5.0 (37500)`. Inside it, according to the reference, are `mobilertc.aar`, an Android library archive, and sample modules.

After the package details and a set of compatibility notes, the reference lists two points under the heading "Contradictions or drift to watch". The first concerns release history. The package's changelog points to pages on an external support portal and does not carry detailed notes of its own, so a developer who wants the detail of what changed has to look beyond the zip file.

The second point concerns documentation gathered by crawling, that is, by automatically fetching docs pages. A crawl of the docs subpages may miss dynamic pages. The reference therefore tells developers to confirm details against the official docs at build time.

Taken together, the reference identifies one specific package, 2.5.0, as its evidence, and it names two places outside that package where fuller information lives: the support portal for changelog detail and the official docs for confirmation.